`{id}` and `{version}` are the two path parameters of the Skills API on Claude Platform. The `{id}` parameter identifies a skill, for example `skill_abc123`. The `{version}` parameter identifies one of that skill's versions. Of the eight operations, just two take both parameters:

```
GET    /v1/skills/{id}/versions/{version}    (Get Version)
DELETE /v1/skills/{id}/versions/{version}    (Delete Version)
```